The artifact style guide of Anthropic's small-business plugin (`small-business/shared/artifact-style.md`) describes the plugin's HTML pages as back-office tools for a small business owner. Its examples are a call sheet, a cash snapshot and a reorder list. The guide prefers polished and legible to flashy, excludes hero banners, marketing gradients and giant mission statements, and condenses the intended look into one phrase: "A ledger, not a landing page."